**Where does Enrichley get its contact info? I assumed it just has a stored list of everyone's work email.**

Enrichley's description of its Claude plugin differs from that assumption. It states that its business contact data comes from third-party B2B data partners and from public sources, including company websites, business registries and professional profiles. For emails, Enrichley says that its Email Finder feature derives likely work addresses from a person's name and the company's domain, and then checks them. Email Finder charges only for the emails that it verifies. Enrichley gives further details at https://enrichley.com/privacy-policy.